`has_more: true` in a `before_id` read of the Compliance API Activity Feed means the client has not caught up yet. Every page sits adjacent to the cursor that was passed, so the loop walks forward toward the present one page at a time. The pages still unfetched are the newer ones, lying between this response's `first_id` and now. They stay unread until the loop finishes or runs again. Persist the cursor only once `has_more` is `false`.